An auction-house chatbot tells Claude the current high bid before each buyer message. After fifty turns, fifty stale bids sit in the conversation, and the developer has started deleting the old ones by hand, which means editing history.

Turn-scoped system messages handle this. They entered beta on September 1, 2026 under the `mid-conversation-system-clear-at-2026-08-21` header. The app puts the bid in a mid-conversation `role: "system"` message and sets this on it:

```json
"clear_at": "next_user_message"
```

The message renders for the current turn only. After that it stays in the history at no token cost, so the app leaves it in place and deletes nothing. Per-turn reminders sent this way don't accumulate, and they don't invalidate the prompt cache or later thinking blocks.